**Troubleshooting the MXC backend of the Anthropic Sandbox Runtime**

These symptoms are documented limitations of the experimental MXC backend (`windows.backend: 'mxc'`) of the Anthropic Sandbox Runtime (srt), which runs Windows commands in an MXC BaseContainer.

**Symptom: Git Bash dies at startup with `0xC0000005`, and there is no crash record.**
Anything built on the MSYS2 runtime (`msys-2.0.dll`) crashes this way inside a BaseContainer, and Windows writes no record of it. Affected programs are Git Bash (`bash.exe`, `sh.exe`), the Unix tools in Git for Windows' `usr\bin`, and git hooks or aliases that run through `sh`. Native `git.exe` works. Use cmd or PowerShell as the shell.

**Symptom: a sandboxed program opened a window on the desktop.**
UI is on for every command. With it off, any program that loads `user32` or `gdi32` fails at startup with `0xC0000142`, and that includes PowerShell, git, node and most other tools. Clipboard access and input injection remain blocked.

**Symptom: a file written to `%TEMP%` is missing in the next command.**
MXC points `%TEMP%`, `%TMP%` and `%LOCALAPPDATA%` at a folder of its own for each command and deletes that folder when the command ends. The file is visible neither to the next command nor on the host. The host's own temp folder can still be written by its full path.

**Symptom: npm or pip caches do not persist.**
The cause is the same. Caches kept under `LOCALAPPDATA` do not last from one command to the next.

**Symptom: file operations on the host pause.**
Host file I/O can stall for several seconds while several sandboxed commands are running at once.